**Controlling how long members work before Claude Desktop requires a restart**

After an admin changes settings in Claude for Government, members can go on working for a period before Claude Desktop insists on the restart that puts the change into effect. The length of that period became configurable in release 2026.08.28.1, for members whose Claude Desktop is version 1.40609.0 or newer. To set it, an admin opens Config > Compliance and telemetry and uses "Restart deadline for configuration changes".